The description of "Evals for AI Agents", Anthropic's on-demand webinar about evaluating agents, explains what makes evaluation hard. In Anthropic's account, the products that people are shipping now aren't single prompts. They are agents that call tools, retrieve context and take several steps before a customer sees output, and each of those steps has a different way to fail.